**Q: What earnings figures go into the LTM and NTM ratios in the S&P Global earnings preview?**

A: Each uses a sum of four quarters. In the `earnings-preview-single` skill of the S&P Global plugin (Anthropic's `anthropics/financial-services` repository), LTM stands for Last Twelve Months, and LTM ratios use the sum of the most recent 4 reported quarters. NTM stands for Next Twelve Months, and NTM ratios use the sum of the next 4 quarterly consensus mean estimates of earnings per share (EPS), retrieved with `get_consensus_estimates_from_identifiers`. The skill is explicit that a single annual figure must not be used for NTM; the four quarterly estimates have to be added up.